# Five mistaken beliefs about the Anthropic Python SDK, corrected

**"A response field that the SDK doesn't document can't be read."** Responses are Pydantic models, and undocumented properties appear on them as extra fields. Read one by name, as in `response.unknown_prop`, or collect every extra field as a dict from `response.model_extra`.

**"A proxy and a custom transport stack on top of each other."** When `DefaultHttpxClient`, the SDK's configurable HTTP client class, receives both `proxy` and `transport`, requests take the proxy and skip the transport. A proxy setup with a custom base URL looks like this, and the `ANTHROPIC_BASE_URL` environment variable can replace the `base_url` argument:

```python
from anthropic import Anthropic, DefaultHttpxClient

client = Anthropic(
    base_url="http://my.test.server.example.com:8083",
    http_client=DefaultHttpxClient(proxy="http://my.test.proxy.example.com"),
)
```

**"Connections stay open unless the code closes them."** The default behavior closes the underlying HTTP connections when the client is garbage collected. Manual control is optional, through `.close()` or a `with Anthropic() as client:` block that closes the HTTP client on exit.

**"Amazon Bedrock has one client class."** It has two, and `pip install "anthropic[bedrock]"` covers both. The `bedrock-mantle` endpoint calls for `AnthropicBedrockMantle`, while the `InvokeModel` API on `bedrock-runtime` calls for `AnthropicBedrock`.

**"`AnthropicVertex` is the class for anything on Google Cloud."** It is the client for Claude Models on Google Cloud (Google managed), set up with `pip install "anthropic[vertex]"`. Claude Models on Google Cloud (Anthropic managed) has its own class, `AnthropicGoogleCloud`, which is in beta.